**Q: What's the Lovable webinar on Anthropic's site about, and do I have to catch it live?**

You don't need to attend live, because it is listed as on demand. The full title is "Building for production ready use-cases: How Lovable scales with Claude", and Anthropic and Lovable present it together. Anthropic describes the session as a technical deep dive showing why leading engineering teams are choosing Claude for production environments, meaning software that serves real users. Three speakers are featured: Anisha Bhalla (GTM, Anthropic), Alexandre Pesant (AI Lead, Lovable) and Prithvi Rajasekaran (Applied AI, Anthropic). The listing is at claude.com/resources/webinars/production-ready-use-cases-lovable.